The two certificates in a local MCP tunnel test on Claude Platform (research preview) have very different lifetimes: 3650 days for the certificate authority (CA) and 90 days for the certificate that the proxy uses. The shorter one starts as a signing request, created together with an RSA 2048 key in `data/tls.key` and naming the tunnel domain as CN. The `-days 90` flag is then set at signing, shown here for Windows PowerShell:

```powershell
openssl req -newkey rsa:2048 -nodes `
  -keyout data/tls.key -out data/server.csr `
  -subj "/CN=$env:TUNNEL_DOMAIN"
openssl x509 -req -in data/server.csr `
  -CA data/ca.crt -CAkey data/ca.key -CAcreateserial `
  -out data/tls.crt -days 90 -extfile data/tls.ext
```